A mobile dog groomer takes a call from a customer with two questions: is she free on Thursday, and if not, when is her soonest opening? Her week is packed, and scrolling through her Mac calendar while on the phone is slow.

She keeps her bookings in BusyCal, so the BusyCal plugin for Claude applies. Its listing in the Claude marketplace names checking availability and finding free time among its abilities, and two of its tools, the named actions that it gives Claude, serve that purpose:

- `query_availability`
- `find_next_available`

The customer's first question is an availability check, which matches `query_availability`. The second asks for the next free time, which matches `find_next_available`. Both tools work through BusyCal on her Mac.